**Q: After moving to another organization, my plan shows resources being created that I already made once. No error, so it's safe to apply?**

Don't treat the lack of an error as approval. When you switch organizations, the Anthropic Terraform provider can stop with `Resource belongs to another organization`, but that is only one possible outcome. The other is a plan that creates a resource again. If you apply that plan, the original resource is left outside Terraform, which means Terraform no longer manages it. Read the plan after any organization switch and look for creations of things that already exist, and apply only if you accept losing track of the originals.